**Q: First time doing this! I opened a transcript in my hill-climb report and it's one giant wall of text. Is that how it's supposed to look?**

No, that fails the trace-format spot-check. In the full viewer of the claude-api skill's `/claude-api hillclimb` workflow (`build-report.mjs`), a transcript should render as distinct turn cards. A single text blob is the sign to look at how your traces are written.

Checking one transcript each round is the routine. With the lite report (`build-report-lite.mjs`), which links to trace files, open one linked file and confirm that it is a JSON list of `{role, content}` turns, shaped like this:

```json
[
  {"role": "...", "content": "..."},
  {"role": "...", "content": "..."}
]
```

Full-viewer users can also run `build-report.mjs <flow> --check` to flag common trace-format mistakes.